The re-round in Anthropic's Claude Code Migration Kit begins when the human, having applied rule amendments, re-pastes `prompts/03-stress-test.md`. If round-1 artifacts exist under `migration/stress-test/`, the prompt resumes from disk state and skips the settings check and file selection. It runs one more bakeoff on fresh files weighted toward the sections that just changed, plus the pilot against the amended rules. It stops early if the same section is re-amended twice. Otherwise it ends at the gate with the amendment queue, adherence findings and round-over-round delta.